The isolved People Cloud connector for Claude lets employees review their direct deposit splits as part of self-service access to their own HR data. According to its listing in the Claude marketplace, account numbers are "always masked" in this view. The feature sits alongside time off balances, pay history and withholding, and the connector's capabilities vary with the organization's isolved configuration and enabled services.